An IT engineer at a furniture retailer wants a script that reads the staff list of the company's Claude Enterprise (claude.ai) organization. She has started writing a helper that adds authentication and version headers by hand, and she wonders whether she needs it.

With the Anthropic SDK or the `ant` command-line tool, she doesn't. The user management endpoints belong to the Admin API, and for Claude Enterprise they need an Enterprise Admin API key with a scope that matches the request. She sets the `ANTHROPIC_API_KEY` environment variable to that key. The SDK and the CLI then send both the key and the `anthropic-version` header for her.

In Python, the client needs no arguments:

```python
client = anthropic.Anthropic()
```

The `anthropic-version` header belongs on every request. If she calls the endpoints with cURL, she passes it herself, together with the key in the `x-api-key` header.